**Chatty question, sorry! We've got a hand-written fallback list from our Claude Opus 5.5 setup, plus a router that can send chats back to Opus 5.5. What needs revisiting for Claude Fable 5.2?**

Three things do. When a request is declined, `stop_details.category` names the refusal category. Handle every category, not only those you've seen from Claude Opus 5.5.

Next, audit the list. An explicit `fallbacks` list, which names the models that re-run declined requests, must contain only Claude Fable 5.2's permitted fallback targets.

Finally, consider the router. Claude Opus 5.5 can't read Claude Fable 5.2's thinking blocks. If a router or fallback moves a conversation from Claude Fable 5.2 to Claude Opus 5.5, the text and tool calls carry over, but the turns after the switch run without that reasoning.